**Null `budget` syntax by SDK**

The `budget` field of a Claude Managed Agents (beta) session update, when set to null, removes the session's spend cap for good and resumes the work that the cap paused. In JSON it is `"budget": null`. Each SDK and the CLI has its own way of expressing that null:

- TypeScript: `budget: null`
- Ruby: `budget: nil`
- Go: `Budget: param.NullStruct[anthropic.BetaManagedAgentsBudgetLimitParam]()`
- Java: `.budget(Optional.empty())`
- C#: `Budget = null`
- PHP: `requestOptions: ['extraBodyParams' => ['budget' => null]]`
- Rust: `.budget(Nullable::Null)`
- CLI: `--budget null`